`execution_identity` is a required argument of `anthropic_beta_bedrock_agent`, the Anthropic Terraform provider's resource for a Claude Managed Agents agent on Amazon Bedrock. It names the IAM role, in your own account, that a session of the agent can take when the create-session request names no role. Amazon Bedrock answers a create-agent request with a 400 error if the role is missing or empty.

```terraform
execution_identity = { aws_role = { role_arn = "<role ARN>" } }
```